**Does a gateway in front of self-hosted Claude Managed Agents have to speak the Anthropic Messages format? I assumed that was the only choice.**

No, there are three choices. With `inference.provider: gateway`, the setting `inference.gateway.format` tells the server which request format your model gateway accepts. Its values are `bedrock-invoke`, `anthropic-messages`, and `vertex-raw-predict`. The matching environment variable is `CMA_INFERENCE__GATEWAY__FORMAT`.

The setting is required and has no default, so you must name a format even if it is `anthropic-messages`:

```yaml
inference:
  provider: gateway
  gateway:
    format: bedrock-invoke
```

This fragment shows only the format, and the other required gateway settings still need values. Your choice also decides the default for streaming, which is on only with `anthropic-messages`.